**Stale subagent calls after a reconnect**

Reading past events after a lost connection has a side effect in Claude Managed Agents sessions with async tools, where the agent keeps working while calls run. The history may include a tool call issued by a subagent whose thread is no longer alive, and a loop that only skips seen or answered calls can still launch it. To discard calls of that kind, the client also needs a record of thread terminations, which it builds from `session.thread_status_terminated` events.